Giving a team one shared calibration of what is material, and giving a new GC or compliance hire the policy landscape on day one, are the purposes behind two optional write-ups. The first is a rubric sorting regulatory developments into immediate, digest and FYI; the second is an index of who owns which policy. Each is offered only when the user supplied no such document of their own, and each reuses what the interview recorded. The offers are scripted in `/regulatory-legal:cold-start-interview`, the setup skill of the regulatory-legal plugin in Anthropic's claude-for-legal repository.